**An agent that loses lookups it made earlier**

Suppose an agent fetches data with a tool, plans to use it many steps later, and finds it gone after a move to Claude Opus 5.6. On Claude 5.5 and earlier models it got a warning ahead of the clearing, but Claude Opus 5.6 gets none. First test whether the agent saves such results in time; the memory tool is one means. If it doesn't, list the tools that return them under `exclude_tools`, an option of the beta context editing feature.